Priya is starting a master's thesis on speech recognition and wants Claude to search real machine learning papers with her. A classmate suggests that she look on the Claude marketplace for a connector, an add-on that gives Claude tools for an outside service.

The one that fits is Lacuna Research. Its listing describes it in a single line: "Literature search over 2.3M ML and AI papers with full text, author profiles and research directions." That means Priya gets more than titles, since the 2.3 million machine learning and AI papers come with full text, and she can also see profiles of the people who wrote them and the research directions in the field. To set it up, she opens the Lacuna Research page on the marketplace and selects the "Add to Claude" button.